To check one library version for flaws in Claude Code, a user can ask "What vulnerabilities exist in log4j 2.14.0?", while a project-wide check reads "Scan my package.json for vulnerable dependencies". A version recommendation comes from "What's the most secure version of lodash?", and a component assessment from "Evaluate the quality and licensing of this npm package". These four sample prompts apply after installation and after the API token is set, and they appear in the Claude marketplace listing for the Sonatype Guide plugin.